**I've set the TLS key and cert for the MCP Inspector, so every port it opens is encrypted now, right?**

Only one of them is. `INSPECTOR_TLS_KEY_PATH` (the PEM private key) and `INSPECTOR_TLS_CERT_PATH` (the PEM certificate or chain) cover the MCP Inspector's web UI listener, which defaults to port `6274`. The two listeners for MCP Apps stay on plain `http`: the sandbox (default port `6275`) and the app-origin server used by apps that declare `_meta.ui.domain` (default port `6278`).

The pair does have one effect outside the web backend. When both variables are set, the CLI's `--print-handoff` flag emits an `https://` deep link, matching the scheme that the UI is served on.